Juno is an AI health assistant for people living with chronic illness, profiled in a Claude Platform customer case study on claude.com. A user talks to Juno by voice or text about how they are feeling each day. The assistant also draws on the medical history and biometrics that the person brings in, and it turns the conversations into symptom patterns and summaries ready for a doctor to read. Juno's voice agents and text agents both run on Claude.